# Glossary: Claude Tag Bundle repositories

**Claude Tag API.** The beta API that includes the endpoints for reading and replacing a Bundle's GitHub repositories. Its beta header is `experimental-claude-tag-2026-10-21`, and access is limited to Claude Enterprise organizations.

**Bundle ID.** The identifier of a Claude Tag Bundle, prefixed `capp_`, as in `capp_011CZkZjLP1cWxj5EtMmdgbq`.

**GitHub App.** The route by which Claude reaches repositories. Its installation in a GitHub organization determines which repositories it reaches.

**Connected GitHub organization.** The place where a repository must live, within the GitHub App's reach, before it can be added to a Bundle.

**`repositories`.** The write access list. Claude can also read anything it lists, since write access includes reading.

**`read_only_repositories`.** The list of repositories that the Bundle lets Claude read but not write to. It can't overlap with the write access list.

**`retrieve`.** The Python SDK method under `client.beta.organization.claude_tag.bundles.repositories` that takes the Bundle ID and returns both lists from one request.

**`update`.** Its companion method, which takes the Bundle ID first and replaces whichever of the two lists it receives.

```python
client = anthropic.Anthropic()

result = client.beta.organization.claude_tag.bundles.repositories.update(
    "capp_011CZkZjLP1cWxj5EtMmdgbq",
    repositories=["acme-labs/*", "acme/api", "acme/web"],
)
```

**`bundle_repositories`.** The `type` of the returned object, which carries `bundle_id` and both current lists. The call above passes only the write list, yet for a Bundle whose read-only list holds `acme/docs`, the response still includes `"read_only_repositories": ["acme/docs"]`.